Olu set `HTTPS_PROXY` on his agency's Claude apps gateway and expected login traffic to show up at the proxy. It never did. He also wonders what will happen to his internal identity provider (IdP) if he changes modes later.

On a gateway with `HTTPS_PROXY` set, IdP discovery, JWKS, token, and userinfo requests go direct by default. Setting `oidc.use_proxy: true` (v2.1.227 or later) routes them through the proxy with a `CONNECT` to the IP address the gateway checked. If he connects by hostname, using `CLAUDE_GATEWAY_IDP_CONNECT_BY_HOSTNAME=1` on v2.1.331 or later, the `CONNECT` goes to the hostname.

Proxy-only egress (v2.1.277 or later), where the gateway leaves hostnames unresolved, flips the default: the IdP hostname is handed to the proxy. To keep his internal IdP direct in that mode, Olu sets:

```yaml
oidc:
  use_proxy: false
```